Trying to set an outcome at `requires_action` earns a 400 error in a Claude Managed Agents session that has async tools (beta). Sent during `running`, the same request is deferred until the turn is over, which is also the moment that an outcome evaluation waits for. The event that behaves in these two ways is `user.define_outcome`.